"Let's try our own key on the production workspace Friday and roll it back Monday if anything breaks." That plan, from a developer on a real-estate listing writer built on Claude Platform, has a flaw: there is no rollback.

Using your own key means attaching a customer-managed encryption key to the workspace. Attaching one is permanent, and it turns off some features. The checking therefore has to happen first. The developer lists the Claude Platform features that the listing writer depends on, compares them with what a key turns off, and attaches the key only if the product still works without those features.

Two timings also affect the plan. On a workspace that already serves traffic, the key takes up to a day to take effect. If it is later revoked or disabled, requests can keep succeeding for up to an hour, then fail.